**Token endpoints with slow downstream calls**

A Claude connector's OAuth token endpoint sometimes depends on downstream calls that are slow. In that case it should send the HTTP response headers and body without buffering them behind upstream work. The developer should also inspect whatever sits in front of the endpoint, whether a reverse proxy, an API gateway, or a WAF (web application firewall), and confirm it isn't holding the response. Claude waits up to 10 seconds on the token endpoint and up to 30 seconds on refresh requests.